**Q: Which Learning Commons Knowledge Graph tools are listed for math in `k12-lesson-plan-creation`, and will the teacher see a summary of what they returned?**

The skill, in anthropics/k12-teacher-skills, lists seven tools for mathematics:

- `find_standard_statement`
- `find_standards_progression_from_standard`
- `find_misconceptions_for_standard`
- `find_learning_components_from_standard`
- `list_standards_for_mathematical_practice`
- `find_curriculum_lessons`
- `find_materials_for_lesson`

The calls are made before drafting begins. Under the skill's instructions, the teacher gets no summary of the results. Knowledge Graph findings are to surface in chat only through the draft's one-line standard read-back, and never as a results summary.